**Tool (Claude API)**

A tool in the Claude API is a function that the developer defines and exposes to Claude. The developer describes what the function does and which inputs it takes, and Claude decides when to call it. Tools exist because Claude cannot check outside systems by itself. Project management software, databases and files are all out of its reach until a tool gives it access to that external data or to an action in those systems.